A client service associate saw a notice last month that a fund was requesting money from a family trust. She now has to find out whether the payment actually went through.

With Addepar connected, the `alts-brief` skill in Anthropic's Claude for Financial Advisors plugin draws on Addepar's private-fund cash movements. These are recent capital calls, contributions and distributions matched against actual cash-account activity. The matching answers "did that call clear?" rather than only "was it announced?".

The skill tells Claude to use the platform's own matches. If Addepar leaves an item unmatched, the brief reports it as unmatched, and Claude does not pair it with a cash movement itself. An unmatched call therefore stays visible to the associate as an open item.